**Edited my agent yesterday. New sessions send `"agent": "agent_abc123"`. Old config or new?**

New. In the CreateSession body of Claude Managed Agents (beta, header `managed-agents-2026-04-01`), a plain ID string in `agent` is shorthand for that agent's latest version. The string form has no place to name a version.

When you want one particular version, for instance to compare an earlier configuration with the current one, replace the string with an object that has `type`, `id` and `version`:

```json
{
  "agent": { "type": "agent", "id": "agent_abc123", "version": 4 },
  "environment_id": "env_abc123"
}
```

Either form satisfies the required `agent` field. To see which versions exist, call `client.beta.agents.versions.list` in the Python or TypeScript SDK.